**Decision record: billing credential for a coding assistant**

**Context.** Our product will use Linked billing, the beta Claude Platform feature through which customers pay for Claude API usage from their own Claude organization. Version one calls Claude only from our servers. Version two adds an agent in a sandbox, which is code we don't fully control.

**Options.** The way the back end bills determines the **Offline access** setting, which allows the `offline_access` scope and therefore refresh tokens.

1. Bill only with the credential of the operator service account, the non-human account that our back end calls the API as. **Offline access** stays off.
2. Bill with customers' own OAuth access tokens. **Offline access** goes on. This route applies when code outside our full control calls Claude for a customer, and also when a team wants every billed request to use the customer's token.

**Decision.** Option 1 covers version one. The sandboxed agent requires option 2, where it holds a token that can bill only the customer it works for. Because version two is already planned, we turn on **Offline access** now and request the scope from the first approval.

**Reasoning on timing.** Enabling it after launch would mean sending every linked customer through approval again to obtain a refresh token. They wouldn't be unlinked first, but each would have to act.

**Unaffected by this choice.** The app needs a default workspace, where requests with customer tokens run, under either option. Every new app needs one even if it never uses those tokens. Without it, the final linking step, which exchanges a one-time code for a connection to the customer's organization, fails with `unauthorized_client`.